A high-volume channel full of warnings or deploy notices holds posts that don't all need investigating. A message telling Claude which kinds of posts to examine and which to skip tailors its behavior to such a feed. The reason to send it is that Claude Tag, with proactive replies on, looks at each new post in the channel, a behavior that fits when every message is an alert worth a person's investigation.